**Q: I could swear I used to add `\\server\share` as a working directory in Claude Code and it worked fine as long as the server was online. Now it's refused. Am I misremembering?**

You remember correctly. Before v2.1.257, Claude Code accepted a network path as a working directory if the path was reachable. That behavior ended with v2.1.257: Claude Code doesn't add network paths as working directories and refuses them without a lookup, since a lookup can contact the host and, on Windows, send it your credentials.

To keep using the share, map it to a drive letter on Windows and pass the drive at launch with `--add-dir`, or mount it at a local path on macOS or Linux and add that path.